`POST /api/v2/statements` submits a statement to the Snowflake SQL API v2 and accepts four query parameters, as listed by the snowflake-api skill in Anthropic's claude-tag-plugins repository. `requestId` is a UUID used for idempotency. `retry`, set to `true`, dedupes against a prior `requestId`. `async`, set to `true`, makes the call return `202` immediately. `nullable` defaults to `true`, which returns SQL NULLs as JSON `null`; setting it to `false` returns the string `"null"` instead.